Read access goes to five permissions in the GitHub App manifest for Claude Code on GitHub Enterprise Server (Team and Enterprise plans):

- **Actions** provides CI status for auto-fix.
- **Commit statuses** provides CI status from providers that report commit statuses instead of check runs.
- **Merge queues** exposes the commits in a merge queue and delivers `merge_group` events.
- **Metadata** is required by GitHub for all apps.
- **Organization members** matches the Claude GitHub App on github.com, which uses it to check a connecting user's organization role when linking an installation.